`ant beta:sessions:events send` in the preview `ant` CLI delivers a message to a Managed Agents session. It needs the session's ID and an `--event` JSON object whose `type` is `user.message` and whose `content` is a list holding a text block. The general form, as used in the "Agents that remember" workshop, is:

```bash
ant beta:sessions:events send --session-id <id> \
  --event '{"type":"user.message","content":[{"type":"text","text":"..."}]}'
```